# Worked example: the identity provider and trust policy for a Claude Tag AWS role

An admin wants Claude Tag to sign in to a role in AWS account `123456789012`. In the **Cloud roles** section of the **Federated agent access** page, she clicks **Connect an AWS role**, copies the values from the **Set the role's trust policy to accept these values** card, and clicks **Cancel**, since the role must be created first. Her values are:

- Issuer: `https://identity.anthropic.com/agents`
- Audience: `sts.amazonaws.com`, shared by all organizations
- Subject prefix: `wimse://identity.anthropic.com/org/org_01Hx7rQkPzT9sN3mVbJw2eYd/agent/`

In the account that will own the role, she creates an IAM OpenID Connect (OIDC) identity provider, using the issuer as the provider URL and `sts.amazonaws.com` as the audience. She keeps the `/agents` path, because the bare hostname or another path would make every sign-in fail with an invalid-token or provider error. She supplies no certificate thumbprint, as AWS verifies the certificate itself.

She then creates the role with this trust policy:

```json
{
  "Version": "2012-10-17",
  "Statement": [
    {
      "Effect": "Allow",
      "Principal": {
        "Federated": "arn:aws:iam::123456789012:oidc-provider/identity.anthropic.com/agents"
      },
      "Action": "sts:AssumeRoleWithWebIdentity",
      "Condition": {
        "StringEquals": {
          "identity.anthropic.com/agents:aud": "sts.amazonaws.com"
        },
        "StringLike": {
          "identity.anthropic.com/agents:sub": "wimse://identity.anthropic.com/org/org_01Hx7rQkPzT9sN3mVbJw2eYd/agent/*"
        }
      }
    }
  ]
}
```

Two things vary by customer: the account ID in the provider ARN and the `sub` value. The `sub` value is her Subject prefix plus `*`, the same string that the card shows in its **StringLike sub** row. Each token's subject begins with that prefix and ends with the ID of one agent (Claude's identity in one Slack channel), and the prefix is the least that the policy must require. Both conditions stay in the policy.